The Zoom Cobrowse SDK is the solution proposed in the customer support co-browsing guide of the Zoom plugin, a Claude plugin in the anthropics/knowledge-work-plugins repository. According to that guide, implementing the SDK allows support agents to view and assist customers' browsers in real time, and it comes with privacy controls for sensitive data. The guide applies it to a specific problem: customers have trouble describing their issues or completing complex forms, and the result is long support calls and high frustration.